**Is there a query option that makes the Compliance API Activity Feed fill in `title` for artifacts and project documents? I get empty strings.**

The empty value is how these activities are returned. As of September 24, 2026, activities about a file, project document, or artifact don't include its name or title: `filename` and `title` are always `null`, an empty string, or omitted. Activities recorded before that date are treated the same way, so reading older history won't give you names either. Have your parser accept all three forms.

The name is available separately. Pass the activity's `claude_file_*`, `claude_proj_doc_*`, or `claude_artifact_version_*` ID to the matching metadata endpoint with a Compliance Access Key that has `read:compliance_user_data`. That lookup isn't possible once the item is deleted, or when the activity has no such ID.